The administrator of a biology research institute wants to report how much the labs spend on Claude's scientific tooling, and the figure he pulled looks low given how often researchers use it. He queried the legacy Claude Enterprise cost report, `GET /v1/organizations/analytics/cost_report`, with `products[]=science`.

The product value `science` is Claude Science. However, use of the Claude Science plugin in chat and Cowork can be reported under `chat`, `cowork` or `chat_cowork_unified` instead, where the last value stands for Chat and Cowork unified, Cowork's features inside claude.ai chat. A query filtered to `science` can therefore miss plugin use. Requesting `group_by[]=product` without the filter lets him see all four rows side by side.

His institute needs a Claude Enterprise plan and an API key with the `read:analytics` scope. Any new integration should call `GET /v1/organizations/analytics/cost`.